Claude Opus 4.6 (`claude-opus-4-6`) and Claude Sonnet 4.6 (`claude-sonnet-4-6`) are the two current models numbered 4.6. The next two version numbers are narrower in reach: 4.7 and 4.8 appear among current models only as Claude Opus 4.7 (`claude-opus-4-7`) and Claude Opus 4.8 (`claude-opus-4-8`). All four have Active status on the Claude API, a context window of 1M tokens and a max output of 128K tokens.